**Building a weekly change digest for a shared agent memory**

Several agent sessions and one backend job write to the same Claude Managed Agents memory store, a public beta feature that keeps text documents across sessions. The team wants a Monday summary of what moved. All of the data comes from `memory_versions.list`, which returns memory versions (the snapshots recorded for each change) newest first and in pages.

**Bound the week.** `created_at_gte` sets the start of the window and `created_at_lte` sets the end. Either can be passed alone. In this Python SDK code, `week_start` and `week_end` hold the bounds:

```python
versions = client.beta.memory_stores.memory_versions

for op in ("created", "modified", "deleted"):
    print(op)
    for v in versions.list(
        store.id, operation=op,
        created_at_gte=week_start, created_at_lte=week_end,
    ):
        print("  ", v.id)
```

The three headings cover everything, since `operation` has exactly those three values and the list can filter on it.

**Attribute the changes.** Each version carries a `created_by` actor object whose `type` is `session_actor`, `api_actor` or `user_actor`. For a closer look at one writer, filter by `session_id` to see a given session's changes, or by `api_key_id` to see those made with the backend job's key.

**Decide how much text to include.** The listing above contains metadata only, which is the default. A digest that quotes every change should add `view="full"` so that `content` arrives with each item. A digest that quotes only a few can stay on metadata and fetch those versions singly:

```python
version = versions.retrieve(version_id, memory_store_id=store.id)
print(version.content)
```

A version that has been redacted has had its `content` cleared, so the digest has no text to quote for it.